`GET /v1/environments/{id}/work/stats` returns statistics on the work queue of a Claude Managed Agents self-hosted environment, where your workers long-poll Anthropic for work items. It is a beta endpoint that takes the `managed-agents-2026-04-01` header. The response has this shape:

```
{type:"work_queue_stats", depth, pending, oldest_queued_at, workers_polling}
```

The `type` value is `"work_queue_stats"`, and the four remaining fields are `depth`, `pending`, `oldest_queued_at` and `workers_polling`.